# Exercise: which replays keep their thinking blocks?

An application on Claude Haiku 5.5 calls the Claude API and receives four `thinking` blocks over a conversation, labeled A, B, C and D in order. Claude Haiku 5.5 has preserved thinking, so the API validates every thinking block that is sent back. In each case below, all other content stays unchanged. Predict what the Python script `prefix_diff.py`, which compares consecutive captured request bodies, reports.

1. The next request replays C and D.
2. It replays B and C.
3. It replays A, B and D.
4. It replays B, A, C and D.
5. It replays none.

**Answers**

1. Accepted. The blocks that survive must form an unbroken run of the original sequence, and trimming from the front keeps that.
2. Accepted. Trimming both ends is allowed, and so is trimming only the back.
3. Rejected. Taking C from the middle leaves a gap, and D, the block after it, fails.
4. Rejected. A reorder breaks the sequence as well.
5. Uninformative. The script prints `replayed thinking blocks in the later request: N` with N equal to 0, so no block was checked and the pair is no evidence about preserved thinking. Harnesses that strip thinking commonly produce this, as does the first pair of a conversation.

**Why cases 3 and 4 need their own line.** The prefix comparison leaves the thinking blocks themselves out, so the `MATCH` or `MISMATCH` verdict does not cover their order. The separate `!` chain line does. It prints `CHAIN-BREAK` when already-sent turns return with thinking altered in a way the API rejects, or when summarized messages were left in place. It is a real break, not a warning, and it counts in the script's exit status.